**I assumed the enterprise macOS example in Claude's Zoom plugin builds its own meeting interface. Is that right?**

No, it goes the other way. In the macOS Meeting SDK scenarios of the Zoom plugin (a partner-built Claude plugin in anthropics/knowledge-work-plugins), the enterprise desktop collaboration app embeds the default UI, meaning the ready-made meeting interface. The stated reason is fast rollout. On top of that embed, the app adds policy-based host controls, and it logs meeting lifecycle and quality stats so they can feed support analytics. Custom UI belongs to a different scenario in the same file, the media-rich custom meeting app.